**Q: I assumed `tunnel-client` unwraps Claude's requests and picks the backend. Then what is `mcp-proxy` even for?**

Both of those jobs belong to the proxy. In a Claude Enterprise MCP tunnel, the request is still encrypted when `tunnel-client` passes it along. `mcp-proxy` decrypts it and compares the request's hostname with its routes, each of which is a name pointing to one Model Context Protocol (MCP) server's internal URL.

For example, a request to `docs.abc123.tunnel.anthropic.com` matches the route named `docs`, so the proxy sends it to that route's server. When the server answers, the proxy returns the response in encrypted form through `tunnel-client` to Claude.